**The four `type` and `reason` pairs of `input_transformations`**

`input_transformations`, the Claude API array returned with the `thinking-binding-controls-2026-08-01` beta header on models that support thinking, has four documented combinations:

- `thinking_dropped`, `prefix_binding_mismatch`: what came before the block isn't what it recorded.
- `thinking_dropped`, `model_binding_mismatch`: this model can't read blocks from the model that produced it.
- `thinking_dropped`, `organization_binding_mismatch`: another account produced the block.
- `thinking_mismatch_allowed`, `prefix_binding_mismatch`: the prefix differs, but the block was read unchanged.

An entry with a `type` or `reason` you don't recognize should be ignored.